A radio network abandoned a redesign of its show-notes plugin and wants the spring build's contents back as the newest entry in the history. The developer expects to unpack the old files and zip them again by hand.

Repacking is unnecessary. The Plugins API serves an archive from `GET /v1/organizations/plugins/{plugin_id}/versions/{version}/content` exactly as stored. For an organization-owned plugin in a `manual` marketplace, that archive can be uploaded unchanged as a new version, provided it meets the current upload requirements. In the Python SDK, with the `write:plugins` scope:

```python
client = anthropic.Anthropic()

with open("spring-build.zip", "rb") as archive:
    version = client.organization.plugins.versions.create(
        "plugin_01Hq3vX8kZcN2mB7pR4tY9wL",
        files=[archive],
        release_notes="Restores the spring build.",
    )
```

A plugin in a Git-synchronized marketplace returns `400`. If the plugin is pinned, the version is stored but not served until someone chooses it.

The API needs an Enterprise Admin API key and a Claude Enterprise organization without HIPAA readiness enabled; Claude Console organizations are excluded.